A freelance developer builds websites for several small shops and wants her coding assistant to reach the outside tools and data she relies on. She has no interest in running and looking after extra servers on her own laptop to make that happen.

Anthropic addressed this on June 18, 2025, when it announced support for remote MCP servers in Claude Code. An MCP server exposes tools and resources that Claude Code can access, and with a remote one the vendor looks after the server. The support lets developers connect their favorite tools and data sources to personalize their coding experience without needing to manage local servers. It was available in Claude Code at the time of the announcement, so she could have started connecting her tools that day.